Web search in Claude Tag is Anthropic's built-in web search tool. It works without a domain entry, a connector, or an environment setting. The searching takes place on Anthropic's servers rather than in the Slack channel's sandbox, so none of the allow layers that govern a channel's network requests apply to it. An admin has no host to allow before Claude can search.